**I added the customer segmentation example server to Claude Desktop and restarted. Nothing popped up. Is there a button I'm missing?**

Connecting the server doesn't display anything by itself. An MCP App is interactive UI that an MCP server renders inside a Claude conversation, and with the example servers you get it on screen by prompting Claude to use the server. With the customer segmentation example connected in Claude Desktop, ask Claude to show you recent customer data. The MCP App then renders inline in the conversation. Claude may first ask for permission to display the app. If the tool runs but no app appears, work through the checks on the Troubleshoot MCP Apps page in the Claude docs.